**Nothing but HTTP 400 from a new Safety Cases API integration**

Picture a script that calls the Safety Cases API and receives status 400 no matter which request it sends. A failure that uniform points to two places. The script may be leaving out a header that each request needs, namely `anthropic-version`. The other possibility is a feature that was never switched on, which is the Compliance API. Check the header and the Compliance API setting alike.